**Sending or omitting `scope` when refreshing Claude sign-in tokens**

`scope` in a refresh request lets an app that uses signing in with Claude, a Beta Service, ask for less than the person originally granted. Every scope listed must be one the person approved. For example, after approval of `openid`, `email` and `offline_access`, a refresh may leave `email` off its list but may not add `profile`. Omitting the parameter returns all approved scopes that are still turned on for the app, including after a previous refresh that narrowed them.